**Q: Where does my backend's token go when I set up a Zoom UI Toolkit session, and how do I switch on things like chat?**

Both belong in the session config object that the Zoom Video SDK UI Toolkit receives. The `videoSDKJWT` field holds the signature, meaning the JWT that the backend generated. Alongside it sit `sessionName`, `userName` and a `featuresOptions` object, in which each feature is turned on with `{ enable: true }`. The React example in the partner-built Zoom plugin for Claude enables six features: `video`, `audio`, `share`, `chat`, `users` and `settings`.

```typescript
const config = {
  videoSDKJWT: signature,
  sessionName,
  userName,
  featuresOptions: {
    video: { enable: true },
    audio: { enable: true },
    share: { enable: true },
    chat: { enable: true },
    users: { enable: true },
    settings: { enable: true }
  }
};
```